**Any concrete example of a reading plan Claude built from a PubMed search?**

Yes. In Claude Academy's literature review example on the gut-brain axis and mood disorders, Claude searched PubMed and curated 42 papers: 12 systematic reviews, 18 RCTs (randomized controlled trials), and 12 mechanistic studies. It arranged them in three phases:

- **Foundation Papers (Week 1):** high-impact systematic reviews and meta-analyses that supply the theoretical framework.
- **Mechanism & Evidence (Weeks 2-3):** studies explaining how the gut-brain axis works, along with the strongest clinical trials showing intervention effects.
- **Gap Analysis (Week 4):** emerging research and contradictory findings, to strengthen the critical analysis.

Those counts and weeks describe that one example.